Writing a million tokens to the 1-hour prompt cache for $8 USD, where the 5-minute cache charges $5 USD, is a $3 USD premium for the longer duration on one Claude model. On that model a million tokens of regular input cost $4 USD, a million cache-read tokens cost $0.20 USD, and a million output tokens cost $20 USD. These are the Claude Opus 5.5 list prices that Anthropic used for its September 2026 cache duration measurement. Other models have their own rates, including for cache reads.